**Keeping file searches out of a directory**

A mobile developer, Kwame, didn't want Claude Code poking through a huge `archive` directory, so he put the deny rule `Glob(archive/**)` in his settings file. Claude Code responded with a warning that the rule is not matched by file permission checks.

File permissions in Claude Code are checked against `Edit` and `Read` rules only, so a `Glob` rule with a path is never consulted. The replacement for `Glob(path)` is `Read(path)`:

```text
Glob(archive/**)   →   Read(archive/**)
```

One place is exempt from this advice: in the `--allowedTools` flag, Claude Code accepts a `Glob` rule without warning. Kwame's rule lives in a settings file, so he changes it to `Read(archive/**)`; the same swap applies to a `--disallowedTools` or `--settings` value. A bare `Glob` rule with no path is matched at the tool level and needs no change.